**I'm building an alert dashboard with one bucket for "tool schema edited" and another for "tool description edited". Which pattern value goes in each?**

One value covers both, so the Claude API's report can't fill two buckets. Preserved thinking's prefix check, which models such as Claude Fable 5.1 run to confirm that the conversation before a replayed thinking block is unchanged, labels either edit `pattern=tool_schema_changed` on a `prefix_binding_mismatch`. Despite the word "schema" in the name, a change to description text alone produces it. To split the cases, compare the tool definitions from the earlier and later requests yourself, looking at both the description and the `input_schema`. Otherwise merge the buckets into "existing tool definition edited".